**I'm new to this. Claude's request just hit my connector's authorization server and I've saved it. How do I decide which screen comes next?**

For signing in with Claude (beta), check these cases in order and take the first match:

1. **Already logged in to your product:** Go to your permission screen, where the person allows Claude to access their account with you. You may treat them as logged out instead.
2. **The request carries `idp_hint=claude`:** Send your sign-in request, which asks `auth.claude.com` who the person is, immediately. Or show your optional Continue with Claude page first.
3. **Neither applies:** Display your login page.

The login page has two exits. A click on its Claude button moves on to your sign-in request. Any other way of logging in skips ahead to the permission screen.